The model gateway requirements for self-hosted Claude Managed Agents are what a gateway has to meet to handle the server's model calls. They matter during troubleshooting when every turn fails: if the gateway's log shows that it refuses part of the request, change the gateway so that it meets those requirements. Check the gateway's address and credential before this step.